**We call Anthropic's Admin API from a shell script over raw HTTP. A coworker's SDK version lists all members, but ours returns a partial list. What's different?**

The SDKs have auto-paging helpers, and raw HTTP has none. A direct call to an Admin API list endpoint, whether from curl or any HTTP client, returns one page per request:

```
GET https://api.anthropic.com/v1/organizations/users?limit=10
```

The remaining members are reached through cursor pagination, in which each follow-up request uses a cursor to continue where the previous page ended. Your script has to make those extra requests itself, following the pagination details in the Admin API reference. If that is more work than you want, the Python SDK's `client.beta.organization.users.list(limit=10)` returns an iterator that fetches the later pages automatically.